**Working curl example for setting a tag on a Claude project, please?**

This calls Update Project Tags in the Claude Admin API, in beta for eligible Claude Enterprise organizations:

```bash
curl https://api.anthropic.com/v1/organizations/apps/projects/$CLAUDE_PROJECT_ID/tags \
    -H 'Content-Type: application/json' \
    -H 'anthropic-version: 2026-10-21' \
    -H 'anthropic-beta: ce-project-tags-2026-10-09' \
    -H "Authorization: Bearer $ANTHROPIC_API_KEY" \
    -d '{
          "tags": {
            "foo": "x"
          }
        }'
```

Set `CLAUDE_PROJECT_ID` to the project's ID and `ANTHROPIC_API_KEY` to an organization-level Admin API key with the `write:project_tags` scope. Replace `foo` with the exact, case-sensitive name of one of your organization's tag keys. Leave the `anthropic-beta` line in, because the request returns `404` without it.